The maintainer of a Ruby app for community-garden plot rentals wants Claude to click through a city parks website and, later, a desktop mapping program. He asks which of Anthropic's SDKs has ready-made classes for that.

Two of them do: Python and TypeScript. Both ship a browser toolset class, which runs the browser use tool (Claude navigating, reading and interacting with webpages), and a computer toolset class, which runs the computer use tool (Claude receiving desktop screenshots and using mouse and keyboard). Both classes are in beta.

To use either class, he writes the agent in Python or TypeScript. He also has to bring the thing being operated. The SDK connects Claude to a browser or desktop, but the developer supplies that browser or desktop, together with a driver, the component that operates it.